Eight tabs make up the default layout of a data pack, an Excel workbook of standardized financial data prepared for investment committee review. An Executive Summary comes first, followed by Historical Financials (Income Statement), Balance Sheet and Cash Flow Statement. Operating Metrics is fifth, Property/Segment Performance is sixth and appears only if applicable, and Market Analysis and Investment Highlights close the workbook. Claude departs from this layout only when explicitly instructed otherwise. The structure is set by datapack-builder, a skill in the Investment Banking plugin of the anthropics/financial-services repository on GitHub.